A team lead reviewing a pull request finds that a colleague has put an entire bridge between C# and a native library into one file. She wants to suggest a tidier layout and needs a concrete one to cite.

The Zoom plugin's UI Integration Guide for Zoom Video SDK Windows, in Anthropic's knowledge-work-plugins repository, offers a template for a C++/CLI wrapper, a project that exposes native C++ code to .NET. Its example folder, `MyWrapper/`, has four files:

- `MyWrapper.h` holds the managed ref class definition, the class that C# sees.
- `MyWrapper.cpp` holds the implementation.
- `NativeCallbacks.h` holds the native callback classes that use gcroot, a garbage-collector-safe reference that lets native code call back into a managed object.
- `Stdafx.h` is the precompiled header.

Her review comment can assign each part of the single file to one of these four.